**Q: Finance is asking about input tokens. Aren't we paying again and again for every old turn-scoped system message that we resend?**

No. In the Claude API, a system message sent with `"clear_at": "next_user_message"` (beta `mid-conversation-system-clear-at-2026-08-21`) renders nothing once it has been cleared and costs no input tokens. Resending a hundred cleared copies adds nothing to the token count.

Removing them does have a cost. On models with preserved thinking, such as Claude Fable 5.2 and Claude Haiku 5.5, each thinking block is checked against the conversation that produced it, and cleared messages remain part of that record. Every copy has to go back byte for byte in its original position. Otherwise the reasoning after the change is dropped (`drop_block`) or the request fails (`error`).